Hana copied her login provider's full discovery address, ending in `/.well-known/openid-configuration`, and is about to paste it into the sign-in settings for her research institute's Claude Desktop installs. A colleague suggests entering two separate endpoint addresses instead.

Both routes exist in Claude Desktop on 3P, inside the `inferenceIdpOidc` object (since version 2.7032.0) that describes the organization's OpenID Connect identity provider. The first is `issuer`, an HTTPS issuer with OIDC discovery. The second is the pair `authorizationUrl` and `tokenUrl`, HTTPS endpoints that are used together when no issuer is set.

For `issuer`, Hana's copied address needs trimming: the value is the discovery URL without `/.well-known/openid-configuration`. She then opens the discovery document and reads its own `issuer` value. If that value ends with a slash, her entry ends with a slash too.